**We're on Claude Enterprise. My understanding is that nobody needs to switch Analytics Chat on, and that access follows whoever can already see the analytics views. Correct?**

Yes, with one specific view as the test. Analytics Chat, which lets you ask Claude plain-language questions about your organization's usage, is on by default for the Enterprise plan. It is located on the Analytics page in Claude. Access follows the All activity view: anyone who can see All activity under Analytics has access to Analytics Chat. The quickest check is to open Analytics and look for that view.